**How do stop sequences interact with Claude JSON outputs?**

*I've long used stop sequences to end generation wherever the text shows up. Same behavior once I add a JSON schema?*

Not quite. A stop sequence is text that ends Claude's generation when it appears. With structured outputs on the Claude API, it ends the JSON early only at a position where your schema permits that text, and the inside of a string value is one such position. Anywhere else, the text counts as output that doesn't match the schema.

Either way, check `stop_reason` before parsing. Parse the JSON only when it is `end_turn`, since any other stop reason means the output might not fit your schema.